**Q: Do I have to quit and relaunch Claude Code after every settings edit?**

Usually not. Claude Code reads its three settings files at session start: the project's `.claude/settings.json`, your personal project file `.claude/settings.local.json`, and your global `~/.claude/settings.json`. After that, most edits to any of them apply to the running session. "Most" is the operative word, since it isn't promised for every setting. Other kinds of configuration follow their own timing: output styles in `.claude/output-styles/`, for example, are read at startup in the terminal, and you need to restart Claude Code after adding or editing one.